**Letting support agents check Claude's answers against our product manuals**

*Our agents ask Claude about product manuals through the Claude API, and they keep asking me, "Where does it say that?" Is there something built in, or do I have to invent my own footnote system?*

There is a built-in feature called citations. You send the manuals as documents in your Messages API request with citations enabled, and Claude grounds its response in them. For each claim it supports, the API returns the exact passages behind that claim. That gives you two things: a way to verify an answer against the manual, and source text you can display to your agents beside the answer. All active Claude models support citations.